If a build that calls Claude from .NET fails after a minor client update, two questions help explain why. First, did the code use something internal to the library, accessible in a technical sense but never intended or documented for outside use? Second, did it depend on something whose change was not expected to affect the vast majority of users in practice? These are the two kinds of breaking change that the Anthropic C# SDK may release in a minor version.